Most turns in a home-renovation planner are quick ("add paint to the list"), but now and then a user asks for a full kitchen cost breakdown. The developer, using Claude Sonnet 5.5, wants more work on those turns without losing the cached conversation. The first attempt returns a 400 error.

On supported platforms, Claude Sonnet 5.5 can change effort, the setting for how many tokens it spends, mid-conversation. A per-message `output_config`, set with a `system` message in `messages`, applies the new level and preserves the prompt cache.

The error comes from the planner's thinking mode. It sends `thinking: {"type": "between_tools"}`, which has the model respond without thinking first. In that mode effort can't change mid-conversation, and a per-message `output_config.effort` at a different level returns a 400 error. Varying effort for each turn requires adaptive thinking, the default on Claude Sonnet 5.5.